Using Claude Code from a browser, from a phone, or inside Slack through Claude Tag is not possible with Claude Console access, and the same is true of Code Review. A team on Console that wants any of these can get them by moving to Claude Enterprise, which also brings custom data retention controls. If the company's procurement already runs through AWS Marketplace, it can buy Claude Enterprise there, since the plan is offered on that marketplace.